Waiting a few minutes and retrying is the fix for one of the results from testing Claude Code's connection to GitHub Enterprise Server, which Team and Enterprise plans support. To retry, select **Test connection** from the connection's **More options** menu in **Organization settings > Git providers**. This advice applies when the additional check that imitates an Anthropic-hosted cloud session's connection never ran, which is reported as `Connection test passed, but a second test could not run.`